**Do I need to normalize embeddings myself before storing them for a Claude RAG pipeline?**

Usually not. In a retrieval-augmented generation (RAG) pipeline, the embeddings (number vectors that represent text chunks) are normalized before storage, but the embedding API typically handles that automatically. It is still worth understanding that the step happens.

Normalization scales each vector to a magnitude, or length, of 1.0. With an imaginary two-number embedding model, [0.97, 0.34] becomes [0.944, 0.331], and [0.30, 0.97] becomes [0.295, 0.955]. Plotted in two dimensions, both normalized points lie exactly on the edge of a unit circle. These normalized versions are what get stored in the vector database.